**On my Windows machine the native messaging host for Claude Code's Chrome integration dies as soon as it starts. I was about to hand-edit the registry. Is there something simpler?**

Try reinstalling Claude Code. A reinstall regenerates the native messaging host configuration, which Claude Code originally installs the first time you enable Chrome integration. That is the suggested fix on Windows when the host crashes on startup.

Chrome reads this configuration when it launches, so restart the browser if the extension isn't detected afterward. To confirm the entry exists, look in the Windows Registry. Chrome uses this key:

```text
HKCU\Software\Google\Chrome\NativeMessagingHosts\
```

Edge uses `HKCU\Software\Microsoft\Edge\NativeMessagingHosts\`.